A platform engineer spins up a new repository for an internal tool. In the team's other repositories, asking Claude for a review in a pull request comment works, but here the same comment produces no check run.

One cause to check is that Code Review, Claude Code's pull request review feature, isn't on for this repository. In that case an `@claude review` comment may start nothing, and the fix is to ask an Owner or a Claude Ship admin to add the repository. There is one exception. If a Claude Approvals policy reads Claude's review, a new comment that contains only `@claude review` can still start one. Either way, the engineer confirms success by finding a **Claude Code Review** check run titled **Code review queued...** or **Code review in progress...** on the pull request.